A 404 error greets a developer at a patent-drawing annotation service who asks the Claude API which companies qualify for no-retention service, using the Python SDK:

```python
client = anthropic.Anthropic()

page = client.beta.user_profiles.eligibility_lists.list(
    policy="efs_edc_20261119",
    limit=1,
)
```

This request needs the `platform-efs-attestation-2026-11-05` beta, which the SDK sends. One thing to check after a 404 is the paperwork: a company gets Anthropic's zero data retention (ZDR) eligibility list only after accepting the **Platform Zero Data Retention terms**. An admin of the organization that creates the user profiles accepts them under **Programs** in the Verification Portal.

Rushing the admin is risky. Accepting too early can give ZDR to end customers (the platform's own customers) who aren't eligible, so the team should first learn how to separate eligible traffic. A 404 is expected if end customers apply to Anthropic directly, because such platforms don't get the list.